The `/mcp` panel in Claude Code lists your MCP (Model Context Protocol) servers, the connections that give Claude access to external tools, databases, and APIs. Next to each connected server, the panel shows a count of that server's tools. It also flags one specific mismatch: a server that advertises the tools capability but exposes no tools.

```
/mcp
```